A legal research startup linked its first law firm so that the firm pays for its own Claude calls. An hour later the firm's credential had expired, and the developer found nothing stored that could renew it.

What's missing is a refresh token, the credential that Linked billing (part of the Claude Platform OAuth beta) exchanges for a new access token. Two conditions must hold to get one. The **Offline access** setting must be on for the app, and the customer must have approved `billing:attribution offline_access`.

The developer checks the app setting first. If the firm approved without `offline_access`, it gets a refresh token by approving again, this time with `billing:attribution offline_access`. The new approval replaces the firm's connection, the record tying its Claude organization to one of the startup's user profiles. No unlink is required beforehand.